**Code review question: what is my webhook handler missing?**

*I wrote a handler that parses each Claude Managed Agents webhook and acts on it right away. My reviewer says it isn't production-ready but didn't say why. Any guesses?*

Two safeguards are likely absent. One belongs in the handler: verify the signature on every delivery.

The other lives outside the handler. You can miss a webhook delivery, and a handler can't react to something it never received. A session could then sit idle, perhaps waiting for approval, without anyone noticing. Add a scheduled job that lists your sessions and checks the idle ones. If your sessions use async tools, have the job also check `running` sessions for calls awaiting your answer. Managed Agents is in beta.